**Extension settings in MCP**

Extension settings let a Model Context Protocol (MCP) extension be configured at a fine-grained level. An extension is an optional addition to the MCP specification, and SEP-2133 (created 2025-01-21) said it may have settings that are sent in client/server messages. Having settings is permitted rather than required. SEP-2133 has Final status and is preserved as a historical record, so the current MCP specification and its changelog hold the authoritative requirements.